**Auto-update is off. How do I pull the latest from a Claude Code plugin marketplace by hand?**

There are two commands. Inside a Claude Code session, run:

```
/plugin marketplace update <name>
```

From your shell, run:

```bash
claude plugin update <plugin>@<name>
```

Here `<name>` is the marketplace's name and `<plugin>` is the plugin's. Without background auto-update, the unattended refresh that runs after a session starts, these commands are how the marketplace's changes reach you. Whether you update manually or automatically, you get a new copy of a plugin only when its computed version changes. If the owner set `"version": "1.0.0"` and pushed commits without changing it, you stay on your cached copy.